`get_rounds_of_funding_from_identifiers` is the call with which the S&P Global funding-digest skill pulls funding rounds for the companies it covers:

```
get_rounds_of_funding_from_identifiers(
    identifiers=[batch],
    role="company_raising_funds",
    start_date="YYYY-MM-DD",
    end_date="YYYY-MM-DD"
)
```

If a company that is expected to have activity returns nothing, the skill retries with the legal entity name or an alternate identifier. The company is logged as "no data" only after the fallbacks have been exhausted.